`managed-agents-2026-04-01` is the beta header required for Claude Managed Agents self-hosted sandboxes, the feature that runs an agent's tool calls on infrastructure you control. Beta headers give access to experimental features and new model capabilities before those become part of the standard API. Self-hosted sandboxes are in beta on every model, and this header value is the one they require.